Noise, as a measured latency search defines it, is the gap between two side-by-side runs of the unchanged baseline (the current setup) over the same tasks. The search weighs many latency changes to a Claude API workload on an eval, and it reads this gap in seconds and in quality. Knowing the noise early means the decision rules are written with their numbers filled in. The same baseline run also feeds the plan's prices and the eval check, which comes before every search.